Raj, the controller at an architecture firm, likes simplicity: one company-wide dollar figure for AI, and nothing else to maintain. His IT lead asks what happens if a few heavy users reach that figure the week a major bid is due.

Claude Enterprise offers what Raj describes. The org-level spend limit is a hard ceiling across all users and surfaces. It needs careful use, however, because hitting it affects everyone simultaneously, which can be disruptive. The bid team would be affected along with the people who drove the spending.

Most admins find that managing consumption at the group and user level gives better outcomes with less operational risk. Raj's firm can start with group spend limits, which give each member of a group the same per-user monthly limit, and add individual limits where needed. Any org-wide limit it also sets remains the hard ceiling.